A team lead at a game studio keeps a list of tools his engineers may use. To save time, he plans to wave through any Claude Code add-on whose catalog has a trustworthy-sounding name.

That shortcut doesn't work for Claude Code plugins. A plugin is installed from a marketplace, the catalog Claude Code fetches it from. The marketplace's name doesn't tell him what each plugin inside it does, so each plugin needs its own review before installation. This holds for every marketplace, Anthropic's own included.

He can start by checking where each catalog came from:

```bash
claude plugin marketplace list
```

The command prints the source each marketplace was added from, such as a GitHub repository or a directory. He then runs `/plugin` in a Claude Code session, selects the plugin, reads its **Will install** section, and reads the plugin's files in its repository.